**Q: With the Compliance API's remote session messages, can I see which computer a tool call targeted, and whether two requests used the same arguments?**

Two fields of the Control block (`type: "control"`) cover this. On the subtypes `remote_tool_call` (a request the server sent to the user's computer) and `remote_tool_result` (the server's refusal of such a request), `host` is the name of the computer that the call was for, as the session reported it. It reads `unknown` on a `remote_tool_result` whose request named no computer. On `remote_tool_call`, `input_sha256` is a hexadecimal SHA-256 hash of the arguments sent with the request, and equal arguments have equal hashes. One exception matters when comparing: a request to say what became of a call may not have that call's arguments.